**Preventing directory traversal in MCP servers**

Directory traversal attacks are the threat behind a MUST-level rule that PR #2465 added to the Model Context Protocol (MCP) specification in its revision dated 2026-07-28. The duty falls on the server, and the required defense is sanitizing file paths. It applies whenever the server is serving resources with the `file://` scheme.